**Size limits for `"dynamic"` skills in SEP-2640**

The value `"dynamic"` replaces the `resources` array when a skill's content is generated so that stable digests cannot be published:

```json
"resources": "dynamic"
```

Under SEP-2640 (MCP Skills Extension proposal, created 2026-04-23, status Final), such an entry gives the host nothing to count. A host that chooses to load the skill applies the 16 MiB total-size limit to what it actually retrieves, and it MAY stop loading the skill once that limit is reached.